Claude in Amazon Bedrock (`bedrock-mantle`) is an endpoint that serves the Messages API on Amazon Bedrock at the path `/anthropic/v1/messages`. It arrived as a research preview on April 7, 2026. Requests have the same shape as those sent to the first-party Claude API, and the endpoint runs on AWS-managed infrastructure with zero operator access. At that launch it was available in `us-east-1`, and customers requested access through their Anthropic account executive.